**What Claude checks at setup, before any deployment**

Asked to set up the repository, Claude is meant to confirm the tooling and leave the resources undeployed for now. It looks for Docker, for an `ANTHROPIC_API_KEY` variable in the environment, for the `ant` CLI (1.6.0 is the minimum version) and for Node.js (22 is the minimum). A missing item leads to an offer to install it, and a missing Docker leads to a pointer to Docker's installation website. These instructions come from the CLAUDE.md file of the Eval-Driven Agent Development workshop in the GitHub repository anthropics/cwc-workshops.